**How to prepare a Claude Enterprise rollout plan for the stakeholder kickoff**

These steps turn a record of Claude Enterprise deployment decisions into the plan that an administrator walks stakeholders through at kickoff.

1. **Read each decision against the written rollout objective.** Every answer should trace back to it. Pluto, the example company in Claude Academy's deployment course, set this objective: every business unit using Claude in its daily work by the end of the quarter, measured as weekly active usage in each unit, without a single security escalation from its Payments & Trust function. If you find one of your decisions hard to explain in terms of your own objective, give it a second look before sharing it with stakeholders.

2. **Check the four hard-to-undo settings.** They are domain claiming, how many organizations to run, the group mapping, and retention. Confirm that each one is either decided or on an owner's desk with a decide-by date.

3. **Close out the open items.** For every decision that remains open, write down three things: what is blocking it, what it takes to unblock it, and a decide-by date. An owner's name alone is not a plan. An open item that has none of the three is the place where a rollout stalls.

4. **Sequence the work.** Give each step an owner and a start date, in this order:
   1. structure
   2. access
   3. governance
   4. spend
   5. visibility on
   6. go-live by group